**Q: Anthropic measured an effect from telling Claude that time matters and showing it a running clock. I put my clock somewhere different in the conversation. Can I still quote those numbers in my latency estimate?**

No. The measured effect belongs to the placement that was measured. Where your Claude API application places the time text differently, those figures don't carry over.

You can either reproduce the measured recipe, placement included, or measure your own setup. Your own timing is useful in both cases, because the seconds saved depend on the model, the workload, traffic load, time of day and the network. Run your quality eval alongside the timing, since pressure to finish can cost quality.